**Q: Can an issue on the Claude Cookbooks repo really be closed without anyone even replying to it?**

Yes, in certain cases. The code of conduct in the issue guidelines for anthropics/claude-cookbooks (`.github/ISSUE_GUIDELINES.md`) states: "Issues that are spam, off-topic, or violate community standards may be closed without response." That names three grounds for a silent close, and the word "may" makes it a possible outcome for such issues.

The same code of conduct also sets the general standard for taking part in the Claude Cookbooks repository, which is that all contributors are expected to be respectful and constructive.